Switching on caching with a single top-level field does not help a Claude Messages API prompt whose first five blocks are static and whose sixth differs on every call. That option, automatic caching, puts the breakpoint on the last cacheable block, so it lands on block 6 and the hash never repeats. The goal is an entry at block 5, the last block that stays the same, which all subsequent requests can read. Reaching it takes an explicit breakpoint: `"cache_control": { "type": "ephemeral" }` set directly on block 5.